Listing members or sending an invite worked without any beta header in the Admin API's user management beta for Claude Enterprise, released July 14, 2026. For read access, all of the `GET` endpoints for user management were also open to an Admin API key scoped `read:org_audit`. The requests that did need a header were those for groups and for custom roles, which had to include `anthropic-beta: ce-user-management-2026-07-13`.